# Two Output Paths Compared: Design Pages and Word in k12-lesson-plan-creation

The `k12-lesson-plan-creation` skill from Anthropic's `anthropics/k12-teacher-skills` repository delivers a lesson as editable, printable documents in one of two ways: Claude Docs and Design pages, or Word documents. The deciding test, in Step 5b, is whether Claude's artifact tool can create an artifact from a published type and what that tool's type list contains. Claude takes the first case that applies.

| | Docs and Design pages | Word documents |
|---|---|---|
| Condition | Design is in the type list | Design isn't listed, or there is no such tool |
| File Claude reads | `rendering/claude-artifact.md` | `rendering/docx.md` |
| How a revision reaches the documents | Only the parts and pages whose content changed are updated | The documents are re-rendered |

## What the paths have in common

Both start from the same file. Having read `references/output.md` and then `references/lesson-json.md`, Claude writes one complete `lesson.json`, which the skill treats as the common baseline of the lesson. It determines what each document carries and leaves the look of a page undecided. Whichever row of conditions applies, the documents are made from this one file.

The rule on the scope of a revision is also the same on either path. When a teacher's change targets a single document, it goes no further than that document. The skill's own examples are "more workspace on the worksheet" and "add a column to the observation grid": the first alters only the worksheet, and the second alters only the document that holds the grid.